Mateo, a QA engineer, has opened local connections for sandboxed commands on his Windows test machine. He notices that calls to his local mock server now succeed although he never added it to the list of permitted domains, and he wants to know why.

With loopback open (`network.allowLocalBinding` on, installed with `--allow-loopback`), Anthropic Sandbox Runtime (srt) on Windows (alpha) sets this environment variable in the sandbox:

```
no_proxy=localhost,127.0.0.1,::1
```

It is set in lower case only, like the other proxy variables. The purpose is to let proxy-aware clients connect to local servers directly. Those requests bypass the filtering proxy, the component that applies the domain allowlist, which explains why Mateo's mock server answers without an allowlist entry. With loopback closed, srt sets no `no_proxy` at all.